# Pre-launch checklist: enabling thinking on Claude Opus 4.6 through 4.8 and Sonnet 4.6

Run through these checks before shipping a feature that relies on Claude thinking before it answers.

**Is the platform covered?** Thinking is stable on each of these:

- Claude API
- Amazon Bedrock, including bedrock-runtime
- Claude Platform on AWS
- Claude Models on Google Cloud, both Anthropic managed and Google managed
- Microsoft Foundry

The feature is eligible for zero data retention (ZDR), with restrictions that apply to Covered Models.

**Does the request ask for thinking?** Claude Opus 4.8, Opus 4.7, Opus 4.6 and Sonnet 4.6 leave thinking off when a Messages API request has no `thinking` field. All four accept `"adaptive"`, where Claude determines whether and how much to think, and all four accept `"disabled"`.

```json
{
  "model": "claude-sonnet-4-6",
  "thinking": {"type": "adaptive"}
}
```

**Is any `"enabled"` left in the code?** That type is extended thinking, which works against a required `budget_tokens` value and is deprecated. Opus 4.6 and Sonnet 4.6 still accept it, while Opus 4.8 and Opus 4.7 return a 400 error. A request that passed on Opus 4.6 with `"enabled"` therefore fails on Opus 4.7. Where both types work, send `"adaptive"`.

**Does the code verify support?** The Models API reports a model's thinking types in `capabilities.thinking.types`. Read every key by itself, without inferring one value from another.

**Is a rejection still handled?** A type reported as supported can be refused for a separate reason, such as the effort level of the request, so keep the error path for 400 responses.